An internal tools lead at a consultancy named a plugin and its marketplace after an unannounced product. She asks whether either name will show up in the usage data that goes to Anthropic.

In Claude Desktop on third-party (3P), Claude Code's usage telemetry includes the names of skills, slash commands, and plugins, so the plugin's name is sent. Marketplace names depend on where the marketplace comes from:

* A marketplace in the device's Claude Code managed settings is sent by name.
* In Code sessions, so is one that the user adds or that a project's Claude Code settings list.
* For plugins from `allowedPluginMarketplaces` or the `org-plugins/` directory, the word `inline` replaces the marketplace name.

Delivering the plugin by those last two routes sends `inline` for its marketplace, but the plugin name still goes. Setting `disableNonessentialTelemetry` to `true` stops this telemetry.